**Q: I'm new to this. Both curl tests against our Claude apps gateway passed. How do I try the actual browser login, and what do I do if it goes wrong?**

The response to your POST to `/oauth/device_authorization` contains a `verification_uri_complete` link. Open it in a browser and confirm the code. The Claude apps gateway should redirect you to the sign-in page of your identity provider (IdP), and after you sign in, you should land back on the gateway with a signed-in confirmation.

How far you get locates a failure. If the browser never reaches the IdP, verify that the redirect URI registered there matches `https://<gateway>/oauth/callback` exactly. If you reach the IdP but bounce back with an error, read the gateway's audit log, which gives the reason, for example `email domain not allowed`.